# The `ArtifactRetrieveResponse` object in the Claude Compliance API

`ArtifactRetrieveResponse` is the object in which the Claude Compliance API describes one version of an artifact. It holds metadata only, meaning information about the version and not the artifact's body. Eight fields make up the object: `id`, `version_id`, `artifact_type`, `title`, `claude_chat_id`, `created_at`, `md5` and `size_bytes`.

## Identity

Two separate strings identify what is being described. The artifact is named by `id`, with a value in a form such as `claude_artifact_abc123`. The particular version is named by `version_id`, with a value in a form such as `claude_artifact_version_abc123`. The two example values begin alike, and the word `version` in the second one tells them apart.

## Description

A second pair of fields says what kind of artifact it is and what it is called. The `artifact_type` field gives a MIME-like type, for example `application/vnd.ant.code`, while `title` gives the artifact's title. Each is typed as a string or null, so code that reads the object has to allow for a null value in either one. They are the only two of the eight fields whose type includes null.

## Origin

Another pair places the version in context. The string in `claude_chat_id` identifies the chat that the artifact belongs to. The string in `created_at` follows the date-time format and records when the artifact version was created, so it is a timestamp for the version.

## Content measurements

The remaining fields, `md5` and `size_bytes`, are a hash and a byte count of the artifact content.